Joining or starting a meeting or webinar is only the third thing a Zoom Meeting SDK app on Electron should do, and it uses credentials suited to the user's role. SDK initialization and event handler registration come first, followed by authentication of the SDK session/token. Once in the meeting, the app handles in-meeting events along with network and media state updates. The Zoom plugin's Meeting SDK Electron 5-Minute Preflight Runbook, in the anthropics/knowledge-work-plugins repository, lays out this sequence as the lifecycle order to verify.